`cache_control` markers are not part of what the Claude API's preserved-thinking conversation check compares. On models such as Claude Mythos 5.2 and Claude Haiku 5.5, that check requires each replayed thinking block to match the `system` prompt, `tools` and earlier messages that produced it. JSON key order is likewise ignored, along with request parameters outside `system`, `tools` and `messages`. The migration script `prefix_diff.py`, which diffs consecutive captured requests, ignores the same three things, so differences limited to them are not reported as edits.